**Comparing the Default Registries of Legal Builder Hub**

The Legal Builder Hub plugin, part of Anthropic's claude-for-legal repository on GitHub, installs community legal skills from registries. An allowlist declares which registries, publishers and MCP connectors those skills may use. The default allowlist arrives with three community registries already configured, which the repository's maintainers say they have reviewed.

| Registry | From | Contents | Location |
|---|---|---|---|
| lpm-skills | Scott Margetts / LegalOps Consulting | Legal project management | `github.com/legalopsconsulting/lpm-skills` |
| awesome-legal-skills | Lawvable | Curated list of AI agent skills for legal work | `github.com/lawvable/awesome-legal-skills` |
| agent-skills | Lawvable | Curated collection of agent skills for legal work | `github.com/lawvable/agent-skills` |

The three differ in scope. lpm-skills is described by a single subject, legal project management, while both Lawvable entries are described as covering legal work in general. The two Lawvable registries have similar names and are easy to confuse: the README calls awesome-legal-skills a curated list and agent-skills a curated collection.

These defaults can be changed in either of two files. One is `references/allowlist-default.yaml` in the repo. The other is the per-install allowlist:

```
~/.claude/plugins/config/claude-for-legal/legal-builder-hub/allowlist.yaml
```

Editing either file is how a user adds a registry, removes one, or switches between the restrictive and permissive modes. Permissive mode, the default, warns on anything off the list, and restrictive mode refuses it. A user who only wants to add a registry of their own can also do so with the `/legal-builder-hub:registry-browser` command.